Getting a Claude account back after Anthropic disabled it on indicators of minor activity depends on passing age verification, since reinstatement follows a passed check. An adult in this position verifies being 18 or over using one of Anthropic's third-party providers, Yoti or Persona. The place to begin is the verification link provided in the notification email.